Requests made from the operations room pass through Olu's gateway, but one request covering the whole workspace does not match his rules. Olu, an analyst who maintains his team's copy of the Claude Tag gateway sample, had mapped access by room.

His mapping sits under `channel_principals`, which is keyed on the `slack_channel_id` claim of the Claude Tag identity token. That claim is present only when Claude is acting in one Slack channel. A token for a workspace-wide request has no such claim, so it matches no `channel_principals` entry.

The README of anthropics/claude-tag-wif-gateway-sample also calls the channel mapping the weakest option, because it checks neither the agent nor the organization. It recommends subject checks: exact agent subjects under `principals`, or the organization's subject prefix under `organization_principals` in `config.yaml`. Those mappings key on the token subject rather than on the channel claim.